Cloud sessions of Claude Code don't honor `defaultMode: "bypassPermissions"` or `defaultMode: "dontAsk"` from your settings files. The setting is ignored silently, and the session starts in the permission mode shown in the mode dropdown instead. One consequence is that a repository's checked-in settings can't start a cloud session in bypass-permissions mode, the mode that disables most prompts and safety checks.